Writing `claude-sonnet-4.6` in the `model` field of a Claude API request fails, because the ID is spelled `claude-sonnet-4-6`. The same status appears when an application still names a retired model, asks for an existing model that its organization cannot use, or calls an endpoint that is not valid. All four mistakes lead to HTTP 404 Not Found, whose error type is `not_found_error`, and retrying the unchanged request is not the fix.